Restoring a self-hosted Claude Managed Agents backup has five prerequisites. The first is the backup, `cma_server-<old-version>.dump.age`, with its backup key, `cma-backup.agekey`. The second is the `age` encryption tool, version 1.4.0 or later, which decrypts the backup. The third is the old release's archive and settings, with idle cleanup turned off. The fourth is disk space for two databases, because the current database stays until you delete it. The fifth applies to Kubernetes deployments: a database administrator login for creating, renaming and deleting databases.